**Worked example: following one misconception through a math plan**

Suppose a teacher wants a lesson on proportionality from `k12-lesson-plan-creation`, a skill in Anthropic's k12-teacher-skills repository. The misconception and equations below are illustrative.

**Writing it up.** The "Vocabulary & anticipated challenges" section holds 3–5 briefly defined key terms and 2–3 misconceptions, each in the skill's three-part form. The primary one might read:

- *What students do:* call every straight-line relationship proportional.
- *Why it happens:* their earlier examples were all both linear and proportional.
- *Teacher move:* have partners compare ratios across the rows of a table.

**Registering it.** In `lesson.json`, `shared.misconceptions` is registered as a `table`. `shared.vocabulary` and `shared.look_fors` (a `list`) are likewise registered as the block to be rendered, since nothing is rendered specially by key name.

**Showing it to the observer.** The `id: "observation_template"` document pulls the table into the third of its four sections:

```
sections:
  "How to use this"        one-paragraph instructions
  "Look-fors"              from_shared:look_fors
                           fill_table headers=[Student, Strategy seen, Next step] blank_rows=8
  "Anticipated challenges" from_shared:misconceptions
  "Exit-ticket sort"       from_shared:exit_ticket
```

**Testing for it.** The first exit-ticket candidate asks whether y = 3x is proportional. A student with the misconception answers yes and is correct, so the item is an affirming instance and fails the skill's misconception test, which requires that student to get it wrong. The swap is y = 3x + 2, linear but not proportional. This follows the rule that a lesson distinguishing X from not-X exits on the not-X case.

**Checking freshness.** Practice problems live under `shared.p1`..`pN`, each with `student` text and optional `teacher` notes and `stimulus` blocks. If y = 3x + 2 already appears there, a different equation is needed, because `shared.exit_ticket` never duplicates a practice problem.